**Gumloop: an agent platform for a whole company**

Gumloop is an AI agent platform that appears on the Claude Marketplace under the label "Powered by Claude". Its listing sums up the product in one line: "Build, share, optimize and control AI agents across your company."

The word "build" applies broadly. According to the listing, Gumloop lets anyone at a company build agents and use them to automate their work. Claude enters at the level of model selection, since teams can choose Claude as the model that their agents use.

Sharing is the second idea. Teams in Gumloop share three kinds of things across the company: the agents themselves, skills, and knowledge. The work of making an agent is also collaborative. Colleagues can build, test and publish agents together, and they can then improve those agents jointly by drawing on the shared knowledge and skills.

Improvement has another route as well, which Gumloop's listing calls self improvement. A run is one execution of an agent's work, and the listing says that agents review their runs and improve how they work. People supply a yardstick too, because users can score runs against the standards that they set.

An agent in Gumloop therefore has two described paths to getting better. In the first, teammates refine it together with shared knowledge and skills. In the second, the agent looks back over its own runs and improves its way of working.